Reviewing an agent's definition the way you review source code requires that it exist as a file. In the Claude Managed Agents beta, agents, environments and skills can all be kept as version-controlled files, with an agent's files in a folder such as `agents/<agent-name>/` and a `claude-lock.json` to go with them. The `ant` CLI command that syncs them is `ant apply`. For direct API calls from the shell, that CLI adds `@file` inlining and `--transform`.